# Sizing exercise: will 1,400 invoices fit in one workflow run?

An agent in Claude Managed Agents (beta, `managed-agents-2026-04-01`) must process 1,400 invoices, and the first plan gives each invoice its own thread. The work goes to a dynamic workflow run, which an agent starts for jobs with many pieces. Check the plan against each limit, remembering that all workflow limits are server-set and cannot be configured.

**The 25-child-thread cap.** A session allows 25 child threads, idle ones counted until archived. A run's threads are exempt, as are advisor threads, so this cap doesn't bind.

**Concurrency.** Today 64 of a run's threads can work at once. At that point the run waits for one to finish before creating another, which slows the job without ending it. The API doesn't promise 64, so keep it out of delivery estimates.

**Lifetime thread count.** The stated limit is 1,000 threads over a run's life, and the plan needs 1,400. Going over the server's limit ends the run with `result.error.type: "thread_limit_error"`. The count might pass 1,000 in practice, so the figure is no hard ceiling, but the plan shouldn't depend on that. Two invoices per thread brings the total to 700.

**Labels.** A phase name listing every vendor would be cut at 64 characters, like a run name; descriptions stop at 256.

**What arithmetic can't check.** The server also limits workflows in ways beyond these numbers. If it refuses the workflow at the start, a `workflow_run.error` arrives and no run exists. Once started, exceeding one of those other limits ends the run with `"unknown_error"`, and breaking a workflow rule that is not a limit ends it with `"program_error"`. Both values appear in `result.error.type`, after a `workflow_run.error`.